**Briefing for Developers: Questions About the Voila API Plugin**

*What does the plugin teach Claude?*
By its listing's account in the Claude plugin marketplace, the Voila API plugin gives Claude knowledge of Voila's REST API schemas, shipment workflows and courier management capabilities. Six topics are named as covered: shipment creation, real-time tracking, manifesting, collections, webhooks and pricing.

*How is the endpoint documentation divided?*
It spans nine categories. Authentication, couriers and labeling are listed first, followed by tracking, smart shipping, and pricing and services. Webhooks, utilities and third-party integrations complete the set.

*Which outside platforms fall under third-party integrations?*
Five are named: Sorted, Peoplevox, Mintsoft, Veeqo and JD. The listing introduces them with the phrase "platforms like", which presents them as examples of the platforms that the category documents.

*Does the plugin contain anything besides documentation?*
Yes, it also bundles scripts written for Node.js and for Python. Their stated purpose is to let users query two things directly: live courier data and field requirements.

*How do the documentation and the scripts differ?*
The documentation describes endpoints, category by category, and couriers form one of those nine categories. The scripts retrieve information by query, including live data about couriers. A developer working on courier management therefore has both a documented set of courier endpoints and a way, in either Node.js or Python, to look up live courier data.